With only a terminal open, an administrator at an architecture firm needs to retire one certificate on an MCP tunnel that her existing integration manages, and she isn't sure what to put in the request body. Nothing goes there. The Claude Admin API's beta Archive Tunnel Certificate endpoint takes both IDs in the URL, so curl sends an empty POST with `Content-Length: 0`:

```bash
curl https://api.anthropic.com/v1/organizations/tunnels/$TUNNEL_ID/certificates/$CERTIFICATE_ID/archive \
    -X POST \
    -H 'Content-Length: 0' \
    -H 'anthropic-version: 2026-10-21' \
    -H 'anthropic-beta: mcp-tunnels-2026-05-19' \
    -H "Authorization: Bearer $ANTHROPIC_API_KEY"
```

If this is the tunnel's last non-archived certificate, the tunnel rejects MCP traffic until a new one is added. The endpoint is deprecated and works for existing integrations with the `org:manage_tunnels` scope only during the migration window. `/v1/tunnels` on the Claude API supersedes it.